Every Plugin uploaded through the Claude Plugins API has to contain its manifest at `.claude-plugin/plugin.json`, however the files are packaged. A Claude Enterprise administrator can bundle everything into one `.zip` or `.plugin` archive. The alternative is one multipart part per file, where the filename on each part states the path inside the Plugin, such as `skills/review-pr/SKILL.md`. Either packaging goes in the `files[]` field of Create Plugin, `POST /v1/organizations/plugins`.